**Runbook: holding a translation team at known versions (Claude Managed Agents, beta, Python SDK)**

Use this when a coordinator, the agent that delegates work in a multiagent session, depends on stored agents that other people keep editing. It assumes the `multiagent_20261001` type, which Amazon Bedrock does not accept.

**Step 1. Inventory the roster.** The roster is `multiagent.subagents.predefined_agents`. Each entry has one of three shapes, and a single list may mix them: a bare ID string like `"agent_abc123"`, an agent reference `{type: "agent", id, version?}`, or `{type: "self"}`, which permits copies of the coordinator.

**Step 2. Decide how each member is versioned.**

- To fix a member at an exact version, write an agent reference that includes `version`.
- To take whatever is newest when the coordinator is saved, write an agent reference without `version`. The latest version as of that save is pinned.
- To reference the latest version of the stored agent in the shortest form, write the bare ID string.

**Step 3. Write the block** and pass it as `multiagent` on `agents.create()` or `agents.update()`.

```python
multiagent = {
    "type": "multiagent_20261001",
    "subagents": {
        "type": "enabled",
        "predefined_agents": [
            {"type": "agent", "id": translator.id, "version": 4},  # exact version
            {"type": "agent", "id": glossary_keeper.id},           # latest at save time
            formatter.id,                                          # latest version
            {"type": "self"},                                      # coordinator copies
        ],
    },
}
```

**Step 4. Count the entries.** The list accepts up to 20, one per unique agent. This roster uses four.

**Step 5. Do not add duplicates for parallelism.** Ten chapters do not need ten translator entries. The coordinator may spawn multiple copies of any rostered agent, so one `translator` entry covers them all.